To enable a single browser tool for a Claude Messages API request, use that member's name as a key and give it `{"enabled": true}`. A prompt-cache marker can't be attached to the member; its place is the top level of the toolset entry. The fields involved are `configs` and `cache_control` on the browser use client toolset, shown here turning on `javascript_exec`:

```json
{"type": "browser_toolset_20260801", "configs": {"javascript_exec": {"enabled": true}}, "cache_control": {"type": "ephemeral"}}
```